**Q: Tools in the Novasol plugin: how many, and what are they called?**

There is one. The Claude marketplace listing for Novasol, a plugin for searching holiday homes across Europe, has a single entry under its Tools heading: `search-properties`. No other tool is named there. The name fits the scope that the listing gives for the app, which is self-catering holiday rental search only, with no booking or payment action. As the listing describes it, a traveler works through conversation, telling Claude the destination, dates, guest count, budget and must-have features, and gets back a ranked carousel of matching homes.